Museum curators use an exhibit-text assistant, and several of them are partway through drafting wall labels with it. The developer wants to retire the setup those drafts run on and stop anyone from editing it, but he can't interrupt the curators before opening night.

Archiving fits this case. In Claude Managed Agents, a beta feature reached through `client.beta()` in the Anthropic Java SDK, each session is created against an environment. Archiving an environment makes it read-only, and sessions that already use it continue.

```java
// Read-only from now on; existing sessions continue
client.beta().environments().archive(environment.id());
```

The curators' open sessions carry on while the environment is frozen. Deletion would not have worked here anyway: `client.beta().environments().delete(environment.id())` is allowed only when no sessions reference the environment, and the curators' sessions still do.